**Skills and scheduled tasks for a recurring audit in Claude Cowork**

A skill saves the rules and grouping of an asset audit so that the check becomes one line. Save it once the rules and grouping are right, then set the skill as a scheduled task in Claude Cowork. Claude can then run the same audit every Friday on whatever is new in the folder and post the summary to Slack. One prompt covers both steps:

```
Save this as a skill called brand-compliance-audit, then schedule it to run every Friday at 2pm and post the summary to #brand-ops.
```